**Three places where agent work happens in Claude Managed Agents**

Claude Managed Agents (beta, header `managed-agents-2026-04-01`) splits an agent's work among Anthropic's server, a session sandbox and your client. Migrating from a Messages API loop or the Claude Agent SDK is largely a matter of assigning each old responsibility to one of them. On Amazon Bedrock, parts of this differ, so the Bedrock-specific guidance comes first there.

*The server.* It stores the agent definition, into which you port your system prompt and tool selection, and it keeps each session's history. It also manages `max_tokens` and `thinking`. Because of that, adopting a newly released Claude model touches none of these three: you update `model` (C#, Go: `Model`) on the definition, and sessions created afterward use it, apart from certain cases that keep the old model.

*The sandbox.* Built-in tools run here. You describe the networking and runtimes that it needs by creating an environment. Files that used to sit on local disk are uploaded through the Files API and mounted as `resources` (C#, Go: `Resources`).

*The client.* It sends and receives events, and it inherits what the Agent SDK did automatically. The job of `max_turns` (TypeScript: `maxTurns`) becomes a count that your code keeps. Slash commands and output styles are applied by your code, either before a `user.message` goes out or after an `agent.message` comes in.

One setting decides on which side a built-in tool call is judged. With `permission_policy: always_ask`, your client reviews every call. With `auto`, the server evaluates each one, and a call that it finds safe runs without your client being consulted.